`stop_reason: "server_timeout"` is what a Claude API request reports when it has Resumable Messages (beta) enabled and reaches the server timeout, the limit on how long the API works on one request. The response has status 200 and sometimes arrives earlier than the timeout value. When it includes a resumption token, the client resumes it just as it would a `max_tokens` stop. A `timeout_error` response occurs in only two cases: the request has no new output, or the API can't stop it cleanly.